A sociology graduate student is drafting a seminar paper on whether younger and older people view President Trump differently. One overall number for the whole population tells him nothing about that gap. His supervisor has also suggested checking whether levels of schooling make a difference.

The Economist - Graphs plugin for Claude addresses this kind of question. The plugin retrieves and visualises data from The Economist's Trump tracker, and according to its listing in the Claude marketplace, answers can be broken down in four ways: by age, education, race and sex.

With the plugin added to Claude, the student asks for the president's popularity broken down by age, which serves his main argument. He then asks for a breakdown by education to follow his supervisor's suggestion. Race and sex are the other two breakdowns that the listing names, should the paper widen.